**Briefing: gcQL composition in the groundcover plugin for Claude**

*What the plugin is.* groundcover is a plugin listed in the Claude plugin marketplace on claude.com. Its listing summarizes it in one sentence: "Investigate production issues with authorized groundcover observability data and compose advanced gcQL queries." gcQL is what queries for groundcover's query tools are written in.

*What it contains.* The plugin's contents are a connector and two components. The connector, itself named groundcover, connects to `mcp.groundcover.com`. The components are called `discovery` and `gcql-advanced`, and this briefing concerns the second one.

*What `gcql-advanced` does.* This component matches the second half of the plugin's summary, the part about composing advanced queries. It composes non-simple gcQL, and the queries are meant for groundcover's read-only public query tools. Both qualifiers come from the listing: the gcQL in question is the non-simple kind, and the tools that it targets are read-only.

*When it applies.* The uses named for `gcql-advanced` describe kinds of query. They include the following six:

- multi-pipe queries
- grouped aggregations
- multiple aggregations
- math
- joins or subqueries
- post-aggregation filters

Grouped aggregations and multiple aggregations are named as separate uses, while joins and subqueries are named together as one. A query that groups results, computes more than one aggregation, and then filters after aggregating would fall under three of these uses at once.